**What should I send when switching workflows from disabled back to enabled?**

*I'm new to this. Updates merge, so changing just the `type` should be enough, right?*

A change of `type` is an exception to merging. In Claude Managed Agents (beta), the `multiagent_20261001` block contains members such as `workflows`, each with its own `type`. An `agents.update()` normally merges into the stored block, but a member sent with a `type` other than the stored one is replaced whole. Moving `workflows` from `disabled` to `enabled` is such a case.

Because the member you send takes the place of the stored one entirely, include its `inline_agents` and `predefined_agents` in the same update. Don't count on the rule that omitted keys keep their values, since a replaced member isn't merged.